Hebbia's prompt generator is a feature of the company's AI platform for knowledge work and an example of its meta-prompting, in which prompts are created to generate other prompts. In Hebbia's words, the generator was "largely inspired by the Anthropic prompt generator." Anthropic's case study of Hebbia says the approach eliminates the need for users to master prompt engineering themselves.